Entering credentials and authorizing a third party through OAuth are sensitive flows. A Model Context Protocol (MCP) server can handle them without the data ever travelling through the MCP client: it supplies a URL, the user opens it, and the exchange happens out of band. Of the two modes of elicitation, the MCP feature for asking users for input, the one that works this way is URL mode. The other, form mode, has the client collect the data.